All the model traffic at an engineering consultancy arrives at its proxy under one shared key, so the IT lead can't tell which employee sent which request. She wants each person to use the work account they already have, with the same sign-in rules as their other tools.

Single sign-on is the option for this in Claude Desktop on third-party (3P) with a self-hosted LLM gateway. It gives per-user attribution and applies the identity provider's enforcement, such as MFA and conditional access. Each user signs in at the identity provider with their own work account, the provider issues a token, and the app sends it to the gateway. She configures the gateway to check the token's signature, audience, and issuer. Single sign-on has its own setup procedure, which she follows in place of the standard **Configure the app** step.